**I actually use the macOS Game Overlay, so I don't want to switch its shortcut off. Can I move Claude Code's Cmd+Esc to another key in VS Code?**

Yes. On macOS Tahoe and later the Game Overlay holds `Cmd+Esc` by default, and rebinding the Claude Code VS Code extension is the alternative to unchecking it. Press `Cmd+K Cmd+S` to bring up the VS Code Keyboard Shortcuts editor, type `Claude Code: Focus Input` in the search field, and give that command a new binding. Watch the result list: the command may show up in several rows, and in that case every row needs the same keybinding.